`IL.md`, the Illinois plausibility-bands file of Anthropic's Claude for Law School Clinics plugin, includes federal rows for appeal and for service. It puts a federal civil notice of appeal at about 30 days after entry of judgment under Federal Rule of Appellate Procedure (FRAP) 4(a)(1)(A), or 60 days if the United States is a party. Rule 4 service of process is listed at 90 days after the complaint is filed under FRCP 4(m), a period the court may extend.